# Design note: limiting access during a rollback with grants in use

**Context.** In self-hosted Claude Managed Agents, a workload authorization grant (WAG, beta) is a short-lived JWT that the server signs for an agent. An authorization server accepts it in exchange for an OAuth access token to an MCP server. Whoever holds the signing key can sign as any agent. The rules below govern the old release's configuration when an upgrade is rolled back.

**Edit the old files first.** An older release's files can reinstate access that was removed since, and can reinstate an earlier signing key. Redo those removals and key changes in the files before the old release starts.

**Guard the audiences setting.** No authorization server's issuer URL or token endpoint belongs in the old release's `agent_identity.direct.audiences`. If one is listed, an MCP server could present an agent token at that authorization server as a grant.

**Withhold the hosts.** The old release's `mcp` lists and `CMA_MCP__ALLOWED_HOSTNAMES` must omit two kinds of host: that of each `wag` credential, the vault entry that ties a session to a grant-protected MCP server, and that of each authorization server. Where startup fails because some other setting names these hosts, take them out there too, together with any entry left empty.

**Return the hosts last.** If the old release has grants, the withheld hosts go back only after this work is finished:

- `agent_identity.wag` is set.
- Missing or changed credentials are replaced.
- After a restore, deletions made since the backup are repeated, and agents whose access had been stopped are stopped again.

At that point the hosts return to the `mcp` lists, `CMA_MCP__ALLOWED_HOSTNAMES` and any other setting they were removed from.